Parents forward school emails to a family-calendar app, where Claude extracts each event as structured data with a date and a category. The developer pays for a judge model to say whether every extraction "looks right."

A programmatic check suits this output better, and it is deterministic and free. Such checks include exact match, contains-substring, JSON validating against a schema, a label from a fixed set, code compiling and a test passing. They fit when the output space is constrained, so the check measures the answer and not the phrasing.

```python
passed = (event["date"] == expected["date"]
          and event["category"] == expected["category"])
```

The app also writes a friendly weekly overview in prose. That text has many valid wordings, so a programmatic check on it would be brittle, and a model judge should grade it instead.